# Changing the budget of a Claude Managed Agents session

Claude Managed Agents is in beta and uses the beta header `managed-agents-2026-04-01`. A session can be created with a budget, which caps its list cost. The cost already counted against the cap is the session's consumed list cost, and work pauses when the session reaches the cap.

Such a session accepts two budget updates. The first replaces the cap with a new `max_list_cost`. The second removes the cap by passing `"budget": null`. After either one, work that paused at the cap resumes automatically.

Budget amounts are in cents, so "500" means $5. A replacement cap may raise or lower the current one, provided that it is strictly greater than the consumed list cost. A cap equal to the consumed amount does not qualify.

Removal cannot be undone. Only a session that currently has a budget accepts a non-null `budget`. A removed budget therefore can't be added back, and a session created without a budget can't gain one later.

Each SDK expresses the null differently:

| SDK | Removing the budget |
| --- | --- |
| Python | `budget=None` |
| TypeScript | `budget: null` |
| Ruby | `budget: nil` |
| Go | `Budget: param.NullStruct[anthropic.BetaManagedAgentsBudgetLimitParam]()` |
| Java | `.budget(Optional.empty())` |
| C# | `Budget = null` |
| PHP | `requestOptions: ['extraBodyParams' => ['budget' => null]]` |
| CLI | `--budget null` |
| Rust | `.budget(Nullable::Null)` |